A trainee adviser notices that a client's bond holdings sit a few points below the planned share. He is unsure whether the gap is big enough to raise or small enough to leave.

The `client-review` skill, from the `meeting-prep-agent` plugin in Anthropic's `anthropics/financial-services` GitHub repository, ties that decision to the client's Investment Policy Statement (IPS), the document holding target allocation, risk tolerance and constraints. Drift is the distance between an asset class's current and target allocation. The skill instructs Claude: "Flag any drift exceeding the IPS rebalancing threshold (typically 3-5%)."

The 3-5% range is what the skill describes as typical, while the figure that governs is the threshold in the client's own IPS. The trainee therefore looks up that number. If the bond gap exceeds it, the drift is flagged, and the skill's later recommendations step can suggest rebalancing trades for a qualified professional to review.